**Making a Telegram bot so a phone can reach Claude Code**

Lucía, a graduate student, runs simulation scripts through Claude Code on her lab workstation and wants to text it from her phone. She uses Telegram daily but has never made a bot.

The Telegram channel for Claude Code fits her goal. A channel is an MCP server, installed as a plugin, that pushes messages into a running session, and Telegram is included in the research preview. The plugin is configured with her own credentials, so the first step happens in Telegram:

1. Open BotFather (https://t.me/BotFather).
2. Send `/newbot`.
3. Give the bot a display name and a unique username ending in `bot`.
4. Copy the token that BotFather returns.

Lucía needs that token later, when she has installed the plugin and runs `/telegram:configure <token>` in Claude Code.